`ANTHROPIC_API_KEY` and `CLAUDE_CODE_OAUTH_TOKEN` are the two repository secrets that Claude Code Action accepts when it is set up manually against the direct Anthropic API, and either one is enough. The first provides API key authentication. The second provides OAuth token authentication, and users on Pro and Max plans can generate that token on their own machine with this command:

```
claude setup-token
```